A product manager at a bicycle maker oversees internal spec documents that her team writes to a strict template. Her developer proposes cutting them into fixed-length pieces, as the team did for an earlier project with messy customer uploads. She wonders whether tidy documents deserve a different method.

Section-based chunking is the stronger candidate here. In RAG (Retrieval Augmented Generation), chunks are the document pieces retrieved into prompts, and this method makes each section its own chunk. The Claude Academy course "Claude with Amazon Bedrock" says it gives excellent results with structured documents and can provide superior results for well-structured internal documents.

For markdown files, the course's Python function `chunk_by_section(document_text)` splits on the pattern `r"\n## "`. The advantage depends on consistent structure. For uploads with no formatting guarantees, character-based chunking is often still the safest choice.